**Comparing the Woodstitch tools that act on an account**

Installing the Woodstitch — Human TTS & Voice AI Evals plugin from the Claude marketplace brings in two things: the Woodstitch MCP (Model Context Protocol) tools, and a skill covering when and how to run a listening test on text-to-speech (TTS) audio. The plugin's listing flags that some of the tools act on the user's account. The four it names differ in what they touch.

| Tool | What it acts on | What it does |
|---|---|---|
| `create_eval` | A study | Creates the study and prices it, at no charge |
| `start_eval` | Account credit | Spends credit up to the quote the user approved |
| `cancel_eval` | A study | Stops the study |
| `delete_file` | An uploaded file | Deletes the file |

The first two rows separate pricing from spending. A study can be created and quoted through `create_eval` without any charge, while `start_eval` is the tool described as drawing on account credit, with the approved quote as its upper limit.

The last two rows are distinguished by their target. `cancel_eval` applies to a study, and `delete_file` applies to a file that was uploaded.

Woodstitch's listing also names three actions that none of its tools perform: sending messages, publishing, and changing access.